Solvely, the learning app from the North American education company Solvely.ai, ranked as the #1 education app on the App Store, according to Anthropic's customer case study of the company. The same case study gave its star rating as 4.8/5. Anthropic listed both figures among the key results for the app, whose learning companions are powered by Claude.